Does your self-hosted Claude Managed Agents server rely on an authorization service of your own? If so, risk detection is off, and it won't be in the console. Tenancy is the next thing to examine. A server configured for several tenants doesn't run risk detection, and neither does a server configured to reject calls that have no workspace. For those two tenant configurations, the evidence is in the startup log, which contains `risk_detection.serve stays off`.